**Q: Where does the Research Desk workshop hook the analysts up to the shared memory? I'd like to see the finished code for that step.**

Look at `src/lib/analysis.ts` in the `research-desk/solutions` folder of Anthropic's anthropics/cwc-workshops repository. That file holds TODO 5, the memory-store mount on analyst sessions. In the Research Desk, a workshop for Claude Managed Agents, each filing analyst covers one ticker and writes what it learned into a shared memory store that the desk keeps forever. The workshop leaves the memory mount unfinished as one of its numbered `TODO(workshop-N)` stubs. The app has the stub at the same path, `src/lib/analysis.ts`, so you can compare the two files or copy the solution over the app's version.